**My watchdog treats a missing `ping` as a dead connection. Safe with the advisor tool?**

*It flagged a request where the advisor ran and no keepalive ever came.*

Zero pings is a normal outcome. When you stream a Messages API request with the advisor tool (beta), the executor model's stream pauses while the advisor model works. During that pause the only events are standard SSE (server-sent events) `ping` keepalives, emitted roughly every 30 seconds. A short advisor call can finish without showing any.

Teach the watchdog where the pause begins and ends. It starts at the `content_block_stop` of the `server_tool_use` block with `name: "advisor"`, and it ends when the `advisor_tool_result` arrives in a `content_block_start` event. Quiet between those two points is expected.